**Smoke test for Idira SWA + spiffe-helper + Claude API?**

Run a real request with the Anthropic Python SDK from where the workload runs, with the federation environment variables and `ANTHROPIC_IDENTITY_TOKEN_FILE` set:

```python
import anthropic

client = anthropic.Anthropic()

message = client.messages.create(
    model="claude-opus-5-6",
    max_tokens=1024,
    messages=[{"role": "user", "content": "Hello, Claude"}],
)
print(next(block.text for block in message.content if block.type == "text"))
```

Passing takes two signals. Claude has to reply, and the **Authentication events** tab in the Claude Console has to show a successful exchange, meaning Workload Identity Federation swapped the JWT-SVID (the identity token from Idira Secure Workload Access) for an Anthropic access token. A reply with no exchange listed means the SDK used another credential. Unset `ANTHROPIC_API_KEY` and `ANTHROPIC_AUTH_TOKEN`, then try again.